Indexing lag is the short delay, roughly 1 to 3 seconds, between a Claude Managed Agents (beta) session emitting the `session.status_idle` event and its output files appearing in `files.list`. During that window, the session-scoped list can come back empty even though the agent wrote files to `/mnt/session/outputs/`. Retrying once or twice handles it, as in this Python SDK example.

```python
import time

for attempt in range(3):  # first try plus up to two retries
    files = client.beta.files.list(
        scope_id=session.id,
        betas=["managed-agents-2026-04-01"],
    )
    if files.data:
        break
    time.sleep(2)
```